**Get Plugin Version (Claude API, organization endpoints)**

Get Plugin Version is an organization endpoint of the Claude API that retrieves a single version of a Plugin. It can return a specific version, selected by that version's ID, or it can return the Plugin's newest version. The method is GET, and the path has two placeholders, `{plugin_id}` and `{version}`:

```
GET /v1/organizations/plugins/{plugin_id}/versions/{version}
```

It differs from List Plugin Versions, which lists a Plugin's versions, in that it retrieves only one.